# How to get a kitchen renovation workbook from Claude

**Step 1: Upload your inspiration.** Images are the one required input. Pinterest boards, screenshots of interiors you like, and photos of particular elements that caught your eye all work.

**Step 2: Consider web search.** This part is optional. Claude can search the web for retailers that suit your design style at different price points.

**Step 3: State the goal.** Tell Claude to work out which style your images show, describe what defines it, and locate materials you can really purchase. Ask for the output as a spreadsheet sorted by material category, which lets you weigh price against quality and see which choices deserve investment.

**Step 4: Add specifics.** The sample kitchen prompt in Claude Academy names five categories: countertops, cabinets, flooring, backsplash, and hardware. For each one it requests 3-5 options at budget, mid-range, and premium levels, listing brands, pricing, quality ratings, and investment priorities. It also spells out the workbook's parts:

- a style guide with a color palette in hex codes
- a material database holding every option
- three packages with auto-calculating formulas
- an ROI (return on investment) sheet with financial projections

**Step 5: Open the real file.** The preview in the Claude chat displays basic table structure. Working formulas, formatting, color-coded cells, and typography may be missing from it even though the Excel file contains them. Download the workbook and look through it in full before you ask Claude for any changes.